From $11.99 USD down to $6.45 USD on average, and from $33 USD down to $12 USD at the 90th percentile: the per-run saving was proportionally larger among expensive runs. Anthropic recorded it on 10 selected BrowseComp browsing problems that Claude Fable 5 already solved reliably without help. Two cautions apply to the lower numbers: a measurement band of about 20%, and their origin in the very runs that picked the problems. The cheaper setup was the Claude Platform's orchestrator strategy, with Claude Fable 5 delegating to a single Claude Sonnet 5 worker.